Marta builds mobile apps and keeps Claude Code in a thin terminal pane next to her editor. Sometimes the token number beside the spinner is missing, and once it started over in the middle of a long task.

Both observations match how Claude Code handles the spinner's token count, its running and approximate tally of one turn's output. The count resets in two cases: at the start of each turn, and when Claude Code compacts the conversation. Compaction would explain the restart she saw mid-task.

The count stays hidden in three cases: before any output has started arriving, when the row is too narrow to fit it, and in screen reader mode. Marta's narrow pane is a probable cause, so she can give the row enough width for the figure. In screen reader mode it remains hidden.